Key deletion in your key management service (KMS) is permanent for organization webhook endpoints (Claude API, beta) that depend on that customer-managed encryption key, meaning the key has encrypted at least one of their values. The failures seen while Anthropic can't use the key never clear: deliveries, along with get, delete, list, create, update, and replace-secret requests, keep failing. You also can't create another endpoint afterward.